A product manager wants one slide: "Had our cheap workers been the expensive model, this job would have cost this much." Her developer searches the Managed Agents (beta) usage fields for such a figure and finds none.

The API reports what actually ran. It cannot produce a counterfactual, a price for a run that never happened, such as the team's workload at all-frontier rates. The developer has to take input, output and cache-read rates per million tokens (MTok) from the pricing page and apply them to each thread's token counts. In Python, with `counterfactual_cost` as his own function holding that rate table:

```python
threads = list(client.beta.sessions.threads.list(session_id, betas=BETAS))
frontier_team_cost = sum(
    counterfactual_cost(t.usage, "claude-fable-5-1") for t in threads
)
```

The rate table serves that what-if only. Every real bill on the slide should come from `usage.list_cost`, which is computed server-side at public list rates.